To flag a key assumption that needs attention, or a cell that has to be updated, a financial model can give that cell a yellow background with the value RGB 255,255,0. The user's own instructions or an existing template take precedence over this convention. It is one of the color standards in the `xlsx` spreadsheet skill, which ships with the Excel demo agent in Anthropic's claude-agent-sdk-demos GitHub repository.